**Connected folders and artifact files in a local Cowork session**

In a Cowork session running on your machine in the Claude Desktop app, Claude Code checks that a local file Claude names for an artifact is a regular file inside the session's connected folders. It can't always confirm this. Causes include a path outside those folders, a path that passes through a symbolic link, and a path spelled in a way that can name a different file than it appears to.